**Tool errors after a tool has started**

A tool error is the way an MCP server reports any failure once a tool has begun running for a self-hosted Claude Managed Agents deployment. The status codes belong to the time before that: `401` for a missing or invalid token and `403` for a missing scope. Using them after the tool has started is harmful, because the deployment can send the request again and the tool then runs twice.